A CI job for a podcast-editing assistant compares each request with the one before it and fails the build if the system prompt differs. The assistant gives every Claude model its own system prompt and routes one conversation between them. The job's verdicts keep disagreeing with production.

With per-model prompts, a request-to-request diff is a poor predictor of preserved-thinking breaks, the cases where the API finds that the conversation before a replayed `thinking` block has changed. It errs both ways: it can flag a pair that the API accepts, and it can pass a pair that the API rejects.

The diff is only a lead in this setup. The team should confirm each suspected or cleared pair by probing the API with the real requests. Sending the same `system` and `tools` wherever one model checks another's blocks removes this kind of break.